**Q: Why would I connect lots of tools to Claude Tag instead of just the one my team uses most?**

Anthropic's own experience points toward connecting more. Running Claude Tag internally, the company found that its value compounds with access to tools and context. Each connected system makes every other one more useful, because Claude can combine context across them. Anthropic's illustration has Claude pulling a thread from Slack, a doc from Drive, a ticket from a tracker and a query from a warehouse into one answer that no single tool could provide.